Variance beyond ±50% signals data too thin to model, so the confidence band stops there and a flag is raised instead. Below that cap, the band percentage is rounded to one decimal place and applied to net cash (inflows minus outflows) to give low and high estimates:

```
band_pct = weighted_avg_stddev_days / avg_payment_lag_days
low  = net_cash × (1 − band_pct)
high = net_cash × (1 + band_pct)
```

The ratio compares the weighted spread of payment delays with the average delay, both in days. This calculation belongs to cash-flow-snapshot, a skill in Anthropic's Small Business plugin.